**Worked example: a console prototype from a catalog export**

Suppose a bicycle shop has a CSV export of its products, no systems to connect, and wants a demo shopping agent. The owner runs `/scaffold-commerce-agent`, a command from the commerce-builder Claude Code plugin in `anthropics/commerce-agents`, and calls it a prototype.

Claude's interview is short in this lane: role, language, domain and where the data is. It does not raise scale, cost or model tier, because the command leaves the config defaults alone until evals point elsewhere.

Before any file is created, Claude sends the whole plan in one message and waits for the owner to say yes. That message gives the role, layout, shell and client, identity binding, each backend method's status (live, sandbox, fixture, stub or absent), sessions, posture, renderer mode, the v1 flow index, the gates, the assumptions made for skipped questions, and the reference tag or commit.

Since only an export exists, the backend is written in the manner of `MockRetail` (a merchant agent would follow `MockRetailMerchant`). It loads the CSV where the mock loads `examples/demo_common/storefront_fixtures.py`, the merchant counterpart being `merchant_fixtures.py`. Only flows the data supports are indexed, and the plan records "fixture-backed".

The prototype's shell is the console, which prints each `ui` event as a labeled block. Had the shop chosen otherwise, a buffered shell would send a turn's events minus `ui_partial` in one response, and a scheduled shell would follow `run_morning_digest.py`. On the Agent SDK the role's `make_options` would be used, and on Managed Agents the role's `managed-agents/` directory with `scripts/deploy_managed_agent.sh`.